**What's the difference between Phase 1 and Phase 2 of the Wonda project?**

Phase 1 was about proof, and Phase 2 is about real users. Wondr Health scoped the first phase of Wonda, its Claude-powered AI coach built with Blank Metal, to show that the experience works before any real participant used it. Phase 2 puts Wonda in front of real participants through a beta rollout, which measures two things: retention and activation. When Anthropic's customer story was written, the first phase had been built and tested and was heading into that beta rollout.